Alignment with the Claude Code SDK shapes how a GitHub workflow configures Claude's action for pull requests and issues. Configuration goes through a pair of unified inputs: one is named `prompt` and the other `claude_args`. Both belong to Claude Code Action, whose README in anthropics/claude-code-action presents them as its simplified configuration feature.